**The error returns even though the stop command said `stopped`**

You ran `claude daemon stop --any --keep-workers`, saw `stopped`, started a new supervisor with `claude agents`, and Claude Code agent view (research preview) still says the background service did not respond. Check your platform and version. For macOS or Linux installs earlier than v2.1.300, the remedy is a newer version followed by the stop command and `claude agents` once more. The command that installs the newer version is `claude update`.